Each newly filed GitHub issue needs to be assessed for complexity and feasibility, labeled, and given a suggested direction for a fix. At Warp, a GitHub Action starts an agent to do that work. The agent's knowledge of what every label means, and of how to research the codebase before it acts, is stored in a file known as the inner skill. This is Warp's issue triage agent.